**Library search in Claude Tag admin settings**

Claude Tag admin settings improved the step of adding plugins and skills to a Slack channel or workspace in Claude Code 2.1.334, released December 1, 2026. Owners and some admins became able to search the rest of the organization's library from there. The ability was not given to every admin.